# Case Study: Two Ways a Claude API Latency Search Was Cut Short

Two teams each ran a measured latency search, comparing many speed changes to a Claude API workload on an eval under an approved budget. Each plan was priced with the final re-run held back. Neither team finished its plan.

**Team A spent down to the held-back amount.** Exploration ended there, but the closing stages went ahead. The team chose its two results (fastest at no more than today's cost, fastest within the cost limit) and continued to the final re-run. That fresh full pass ran each result, up to two of its ties and the baseline, meaning the current setup, on tasks the team had set aside. Its numbers went into the report. The closing stages would also have run had the plan been completed or the latency target been met.

**Team B was told to stop** by the person who approved the search. This fourth kind of ending is the only one with no closing stages. Billing ended at once, and the report gave what stood.

A hand-over sets the results, their ties and the baseline next to each other, with seconds at the chosen percentile, any second wait being tracked, quality, cost per task and the count of full passes. Under each result goes every kept change's share, the effect of removing it alone. Team B had not yet removed one kept change, so that line carried the change's own measured ratio with a label saying so.

Both reports listed what remained unexplored: levers not tried, configurations not run and combinations not crossed. Each entry gave an expected size and the cost of testing it, which every report includes whatever the ending.